In a hotel group's guest-message responder on Azure App Service, a background thread posts the app's Microsoft Entra token to Anthropic, stores the result, and sets a timer to repeat. The thread sometimes dies, and Claude API calls fail until someone restarts the app.

The steps are correct for Workload Identity Federation: fetch the Entra token, exchange it at `POST /v1/oauth/token`, and call Claude with the access token that comes back. The Anthropic SDK can run the exchange and refresh loop itself once it is given an identity token provider. In Python, that is the `identity_token_provider` argument of `WorkloadIdentityCredentials`:

```python
identity_token_provider=fetch_entra_token
```

Here `fetch_entra_token` is the app's function that returns the Entra token string. Where the option takes a token provider, as it does here, the SDK calls it again for each refresh, so the thread can go.